**Failing** and **Disabled** are two states that the Claude Console's **Delivery** column can show for an OpenTelemetry destination, the OTLP endpoint that receives Claude API spans. Each reveals detail on hover. Point at **Failing**, which means the last delivery failed, to read the last error. Point at **Disabled**, which means the destination receives no spans, to read the reason. The displayed state can lag by up to a minute.